**Q: I like naming my MCP servers by host and port so that I can tell them apart. Any problem doing that with Claude Opus 5.6?**

It can break your requests. With the MCP connector, where servers are listed in `mcp_servers`, Claude Opus 5.6 rejects some server names. `localhost:8080`, which contains a colon, is one of them.

A short name built from ASCII letters, digits, hyphens and underscores is accepted as it is, for example `example-mcp`. For a name that falls outside that pattern, send a test request to Claude Opus 5.6. If the name is rejected, the request fails with a 400 error whose message gives the naming rules.